`<planning>` tags hold the reasoning that the Claude Cookbook's synthetic test data meta-prompt (the prompt that requests a test case for a prompt template) asks Claude to write first. The plan has two numbered steps. Step one summarizes the prompt template and identifies the goal of the user who created it. Step two goes through each variable and considers what a paradigmatic, realistic example of it would look like. The test case follows the plan. Both meta-prompt versions in the Python notebook, with and without user examples, include these steps.

```
First, in <planning> tags, do the following:
1. Summarize the prompt template. What is the goal of the user who created it?
```